`echo $TARIFF_API_KEY` prints a meaningless string inside the sandbox of an electricity-price comparison agent, and its developer suspects the key was saved wrongly. On Claude Managed Agents this output is expected for an `environment_variable` vault credential. Sandbox code sees only an opaque placeholder, and the real secret replaces it at egress, as the request leaves.

The swap has two limits. It happens only on requests to the credential's allowed hosts, and only in request headers and body, never in the URL path:

```json
{
  "display_name": "Tariff API key",
  "auth": {
    "type": "environment_variable",
    "secret_name": "TARIFF_API_KEY",
    "secret_value": "<real key>",
    "networking": {
      "type": "limited",
      "allowed_hosts": ["api.example.com"]
    },
    "injection_location": { "header": true, "body": false }
  }
}
```

Here a `curl` call that sends the variable verbatim in a header to `api.example.com` carries the real key. This credential type is not yet supported on self-hosted sandboxes.